**Is there a way to keep Managed Agents definitions in source control, like we do with the rest of our infrastructure? Our app is Java.**

Yes, and it is the recommended way to work with Claude Managed Agents. Define both your agents and your environments as version-controlled files, then sync them with the Anthropic CLI:

```
ant apply
```

This is preferred over creating them in application code. The Anthropic Java SDK does have `client.beta().agents().create` and `client.beta().environments().create`, but in-code creation is for situations where you must provision programmatically. With the file-based setup, the `ant` CLI handles creating and updating, and your Java code keeps the agent ID and uses it when it calls `client.beta().sessions().create`.